CodeRabbit is an AI code review platform. It was founded in 2023 by Harjot Gill, the company's CEO, and its stack consists of the Claude Platform and Claude Code. Anthropic profiled the company in an article dated May 27, 2026, which put its scale at 2 million pull requests (PRs) reviewed per week across more than 15,000 customers.